# Comparing the three conversion skills in the NVIDIA FLARE plugin

NVIDIA FLARE (NVFLARE) is a plugin in the Claude marketplace on claude.com. Its skills cover federated learning conversion, job diagnosis, federated statistics, and Auto-FL optimization and reporting. Three of the skills it lists handle the first area, turning existing training code into an NVFLARE federated job.

| Skill | Code it starts from | Mechanism named in the listing |
|---|---|---|
| `nvflare-convert-huggingface` | Hugging Face Transformers Trainer or TRL SFTTrainer training code | `flare.patch(trainer)` |
| `nvflare-convert-lightning` | PyTorch Lightning training code | Lightning Client API patch |
| `nvflare-convert-pytorch` | Plain or manual PyTorch training code | Client API model exchange |

**What they share.** All three descriptions begin from training code that already exists, and all three end in an NVFLARE federated job. Each one also names local validation and job export alongside its conversion mechanism.

**Where they differ.** The Hugging Face and Lightning skills both rely on a patch. For Transformers Trainer or TRL SFTTrainer code, the call is:

```python
flare.patch(trainer)
```

For Lightning code, the listing calls the mechanism the Lightning Client API patch. The skill for plain or manual PyTorch is described differently: it uses Client API model exchange.

**Telling the two PyTorch skills apart.** Code written with PyTorch Lightning belongs to `nvflare-convert-lightning`, whose description restricts it with the words "use only when the request names federated/NVFLARE". Hand-written training code belongs to `nvflare-convert-pytorch`, which the listing says to use when the user names plain PyTorch.